**Q: I've been keeping my Claude Skills library tiny because I'm worried a pile of Skills, especially ones with huge reference files, will eat the context. Justified?**

You can have many Skills available without overwhelming Claude's context. The reason is progressive disclosure: Claude first scans only a Skill's metadata (the description at the top), loads the full instructions only when the Skill matches the task, and opens reference files only when it needs them. Large reference files follow the same rule. In Claude Academy's design skill example, the catalog contains 400+ visual techniques, yet it doesn't load until Claude needs to select techniques to address a specific weakness in a design.